Three contractors built three parts of a dance-studio booking system, in C#, Go and Ruby, all on Claude Models on Google Cloud (Anthropic managed). Each files a different bug about per-member records, and the project manager opens three tickets.

One cause explains them all: outdated SDK clients break user profile calls on this platform, and the symptom depends on the language.

- **Wrong address:** C# `Anthropic.GoogleCloud` before 1.0.1 sends the calls to the workspace URL. So do Python before 2.3.0, TypeScript `@anthropic-ai/google-cloud-sdk` before 1.1.1, Java before 3.3.0 and PHP before 1.3.0.
- **Beta namespace only:** Go before 2.3.0 offers nothing but `client.Beta.UserProfiles`.
- **Exception:** Ruby before 2.3.0 raises `NotImplementedError`.

The three tickets can be merged. Each part should use the latest SDK client or call the organization-level base URL.